**ID token signing algorithm**, displayed on an app's **Settings** tab in the Claude Console, is the value that manual verification compares against. For a Sign in with Claude (beta) ID token, the header's `alg` must be that algorithm, and a token with any other is rejected. One exception applies: during an algorithm switch, which takes effect within 2 minutes, accept both ES256 and RS256.